Unit tests for a telecom's add-on inventory service run offline, and the hand-invented mock data let a crash slip through when a description came back empty. The developer wants a realistic fixture.

The Plugins API (Claude Enterprise only) publishes an example response for `GET /v1/organizations/plugins`. Plugins sit in `data`, beside a `page_`-prefixed `next_page` token. An abridged version:

```json
{
  "data": [{
    "owner": { "type": "organization" },
    "marketplace_id": "marketplace_01Lp8uM5qS1yG6tV3aW4kQ7r",
    "created_by": { "type": "api_actor", "api_key_id": "apikey_01Nq9vN6rT2zH7uW4bX5mR8s" },
    "organization_installation_preference": "available",
    "organization_installation_preference_inherited": true,
    "content_scan": { "status": "completed", "assessment": "pass", "reason": null },
    "components": [
      { "type": "skill", "name": "account-research",
        "description": "Researches a customer account before a call." },
      { "type": "mcp_server", "name": "crm", "description": null }
    ],
    "reach": "remote"
  }],
  "next_page": "page_xK9f2LqT7vNw3pRzBd8sHy"
}
```

The `components` array lists what the plugin contains, here a skill and an MCP server. The server's `description` is `null`, as is `content_scan.reason`, so the parser must tolerate `null` in both places.